Rafael's team at an energy company uses Claude Platform on AWS. He was asked to retire an agent's outdated notes, and the snippet a friend sent him points at `api.anthropic.com` with an API key, while his shell holds AWS credentials.

The notes sit in a memory store, a named container for agent memories (beta). On Claude Platform on AWS, the archive request goes to a regional host, is signed with SigV4 from AWS credentials, and names the workspace in a header:

```bash
curl https://aws-external-anthropic.$AWS_REGION.api.aws/v1/memory_stores/$MEMORY_STORE_ID/archive \
    -X POST \
    -H 'anthropic-version: 2026-10-21' \
    -H 'anthropic-beta: agent-memory-2026-07-22' \
    --aws-sigv4 "aws:amz:$AWS_REGION:aws-external-anthropic" \
    --user "$AWS_ACCESS_KEY_ID:$AWS_SECRET_ACCESS_KEY" \
    -H "x-amz-security-token: $AWS_SESSION_TOKEN" \
    -H "anthropic-workspace-id: $ANTHROPIC_AWS_WORKSPACE_ID"
```

The session token goes in `x-amz-security-token` and the workspace ID in `anthropic-workspace-id`. Rafael double-checks `MEMORY_STORE_ID` first, since archiving can't be undone.